**Using one end customer's profile from two of your organizations**

Say you created an end customer's user profile in your Claude API organization and now want to send its ID from your Claude Platform on AWS organization. That request gets a `400` of type `invalid_request_error`, because the profile and the request have different organizations of origin. The mismatch rule applies outside Microsoft Foundry, on the platforms that check the ID on every request. The way around it is user profile sharing between the two organizations, which your Anthropic account team can set up.